**How a Claude Code plugin's hooks and MCP servers get their packages**

Hooks and MCP servers in a cached plugin may need npm or Bun packages, and Claude Code supplies them whenever it makes a new copied version directory. That happens on install, on update to a new version, and at the start of a session where an enabled plugin has no cached copy, as on a new machine. Nothing is installed unless a `package.json` and a supported lockfile both sit in the plugin's root directory. You can't switch off this automatic dependency install through settings or environment variables.